**I thought `unrestricted` networking on a Claude vault credential meant the secret could go to any site on the internet. Is that right, and how do I narrow it?**

Not quite. On an `environment_variable` vault credential in the Managed Agents beta, the `networking` object sets the outbound hosts that the secret value is substituted on, and it has two modes.

With `"type": "unrestricted"`, the secret is substituted on any host that the session's Environment network policy permits egress to. That policy is then the only boundary on where the secret can reach.

With `"type": "limited"`, the secret is substituted only on requests to the hosts listed in `allowed_hosts`:

```json
"networking": {
  "type": "limited",
  "allowed_hosts": ["api.example.com"]
}
```

Choose `limited` to confine the secret to particular hosts.